**Getting access to customer-managed keys on Claude Platform**

*Q: Is Enterprise Frontier Safeguards the only way to get customer-managed keys? We haven't set it up.*

No, it's one of three routes. Before anyone can attach a customer-managed key (CMEK, an encryption key you hold in AWS KMS, Google Cloud KMS, or Azure Key Vault) to a Claude Platform workspace, the organization must have access to the feature. You can get it in these ways:

* Through Enterprise Frontier Safeguards (EFS), which is in beta.
* Without EFS, by contacting your Anthropic account team.
* By applying for Enterprise Data Controls.

Since you don't have EFS, the account team and the Enterprise Data Controls application are both open to you.